Reviewing machine-written rules is new work for a policy analyst at an ad network. Her engineer sent her the JSON that came out of one sentence she wrote, and she wants to know what each key means before she approves it.

In the Claude Cookbook guide "Content policy enforcement with Claude", a Python notebook, `compile_single_rule` returns rules like this synthetic example:

```json
{
  "id": "custom_signup_bonus_over_1000_review",
  "policy_ref": "custom",
  "policy_text": "Sign-up bonus offers greater than $1000 must be flagged for review.",
  "action": "flag",
  "uses_llm_fields": true,
  "scope": {"not": {"field": "state", "op": "eq", "value": "NJ"}},
  "when": {"field": "signup_bonus_over_1000", "op": "eq", "value": true}
}
```

Rules added from a sentence carry `policy_ref` set to `"custom"`, and `policy_text` holds the clause in prose. Their `action` is `"flag"` or `"block"`. `scope` says where the rule applies and `when` says what makes it fire. Each condition names a `field`, an `op` such as `"eq"` and a `value`, and wrapping it in `"not"` negates it.